# How to edit or drop something you queued in Claude Code

Claude Code queues what you submit with `Enter` while Claude is working. Until an entry is sent, you can pull it back.

## Messages and commands

1. Put the cursor on the first line of the input box and press `Up`.
2. Claude Code removes the queued messages and commands from the queue and places them in the input box, one per line, above any text you had already typed.
3. To resubmit, edit the text and press `Enter`. It goes back into the queue as a single entry, even if it began as several.
4. To drop it, clear the input box.

## Shell commands

A shell command is an input prefixed with `!`, such as `! npm test`. Like most other queued commands, it is held until the turn ends, when Claude Code runs the held entries one at a time in the order you queued them.

Taking one back has two conditions: the input box must be empty, and nothing else may be queued. When both hold, `Up` returns it and the input box switches to shell mode. When either fails, the command stays in the queue with its `!` prefix and runs after the turn.

## Timing around `←`

Pressing `←` moves the session to the background, and the switch may have to wait. If you take text back during that wait, Claude Code cancels the switch and your text remains in the input box. If you do it at the instant the session moves, the text is not sent and disappears along with the foreground screen.

To get a lost message back, reopen the session, make sure the prompt is empty and the queue holds nothing, and press `Up`. Every message you took back was saved separately in command history.